A manufacturer's maintenance-ticket MCP server sits behind an MCP tunnel in Claude Enterprise on Docker Compose. The tunnel client's log shows `relay authenticated`, so the engineer wants to sign off. When a plant manager asked Claude to use a ticket tool, though, this check on the stack's proxy, `mcp-proxy`, printed nothing:

```bash
docker compose logs --since 2m mcp-proxy | grep "request completed"
```

Provided she ran it within 2 minutes of the call, the tunnel isn't verified. `relay authenticated` shows that Anthropic accepted the connect token, while only the tool call proves that the domain and certificate are correct.

Two outcomes call for finding where the request failed: no `request completed` line for the call, or a line whose `status` is something other than `200` or `202`. The exception is a `401` before the member signs in, which is normal. Her case is the first, so she traces the failure next.